**A ceiling that hits everyone at once**

One Claude Enterprise control applies to every member and every Claude surface together, so the moment it is reached, the whole organization feels the effect at the same time. That control is the org-level spend limit, available as a hard ceiling on consumption. Because of the disruption it can cause, most admins handle day-to-day consumption at the group and user level, where they find results better and operational risk lower.